**Q: I assumed every new skill produces `claude_skill_created` in the Compliance API, but one of ours never appeared under that type. Is the feed dropping events?**

Check whether that skill works as a plugin. In the `GET /v1/compliance/activities` feed, such a skill is logged under a plugin activity in place of the skill activity, so `claude_skill_created` isn't recorded for it. The substitutions are:

- `claude_plugin_created` instead of `claude_skill_created`
- `claude_plugin_deleted` instead of `claude_skill_deleted`
- `claude_plugin_enabled` instead of `claude_skill_enabled`
- `claude_plugin_disabled` instead of `claude_skill_disabled`
- `claude_plugin_security_scan_completed` instead of `claude_skill_security_scan_completed`

Replacement follows a different naming pattern: `claude_plugin_version_created` stands in for `claude_skill_replaced`. Include the plugin types in your `activity_types[]` filter to catch both kinds of skill.